**Customer-managed key: permanent, and not the bucket's**

A customer-managed key stays with a Claude Platform workspace permanently once it is attached. This matters when the workspace uses Enterprise Frontier Safeguards (EFS, beta) with customer-owned storage, which keeps Sealed Safety Data in a Google Cloud Storage bucket in your own cloud account. That bucket has an encryption key of its own, and the workspace should be given a different one.